**Can I cancel a workflow run before the restored server boots?**

*One dynamic workflow run was open when we backed up self-hosted Claude Managed Agents, and it finished afterward. I don't want it doing its work twice, but there's no server up to call.*

Yes, and you don't need a running server for it. Use `cma-server sched` to list runs and end them while no server is running; the documentation in the new release's archive shows how.

Your concern is valid. On startup, the server resumes each dynamic workflow run that was open at backup time, so a run can perform its actions again. End every run that must not continue before you start the server. This applies to backups taken on release 0.20.0 or later; for earlier backups, skip the step.